Pinning the tool list is the recommended step for an MCP server whose tools can change, when Messages API code moves to Claude Sonnet 5.6. The reason lies in the prefix check: each time a `thinking` block is sent back, the API verifies that the system prompt, the tools and all earlier messages are unchanged. Tools are part of that prefix, so a different tool list fails the check, and by default the request gets a "bound to a different conversation" 400 error.